Background updates are off when Claude Desktop launches a Claude Code that an administrator preinstalled on a Linux SSH host, so version matching deserves attention. A device running a release before 19.39161.1 requires exactly one version of the remote server and exactly one version of Claude Code, whereas 19.39161.1 and later releases accept older copies as well. These rules apply to SSH remote sessions when the `sshHostProgramsPreinstalled` key is set to `true`.